`url` and `title` in each `tabs` entry of a `browser_state` block originate from the webpage and end up in text Claude reads, which makes them a prompt-injection surface in the Claude API's browser use tool (`browser_toolset_20260801`). The API handles the two differently. URLs are rendered verbatim, so sanitize page-supplied URLs before populating `tabs`. Titles have double quotes and backslashes escaped by the API, so don't pre-escape them, or Claude receives them double-escaped. Truncating or dropping a suspicious title remains worthwhile.